**Reference: questions and tools in the Finaloop plugin for Claude**

The Finaloop plugin appears on the Claude marketplace (claude.com/marketplace/plugins/plus-margins), where it is billed as "Your business financial brain." Its listing says that users can talk, in real time, to every number in their business.

**What a user can ask**

The listing invites users to "Ask anything" and gives five example subjects:

1. Sales and profits.
2. Blended ROAS. ROAS stands for return on ad spend, and a blended figure combines advertising channels.
3. True SKU margin. A SKU, or stock keeping unit, identifies a single product or variant.
4. Cash runway, meaning how long available cash will last.
5. Anomalies, meaning figures that depart from the expected pattern.

Beyond questions, the listing says that users can build dashboards and schedule reports in plain English.

**The nine tools**

Finaloop's listing names these tools, in this order:

```
get_fdql_syntax
list_datasets
get_dataset_schema
list_my_companies
execute_query
get_distinct_values
get_sample_rows
open_transactions_requiring_input
open_integration_connection
```

The names sort by their opening verb. Four begin with `get`: `get_fdql_syntax`, `get_dataset_schema`, `get_distinct_values` and `get_sample_rows`. Two begin with `list`: `list_datasets` and `list_my_companies`. Another two begin with `open`: `open_transactions_requiring_input` and `open_integration_connection`. The remaining tool, `execute_query`, is the only one whose name begins with `execute`. The listing gives the tool names without descriptions or parameters.